Before writing any code for a board-game rules assistant, two co-founders argue about hosting. One has credits with a cloud vendor, and the other wants to call Anthropic directly. Both worry that choosing now will cut them off from the plain "send a conversation, get a reply" interface they want.

That interface is the Claude Messages API, which gives direct model prompting access and suits custom agent loops and fine-grained control. It is available on seven platforms:

1. Claude API
2. Amazon Bedrock
3. Amazon Bedrock (bedrock-runtime)
4. Claude Platform on AWS
5. Claude Models on Google Cloud (Anthropic managed)
6. Claude Models on Google Cloud (Google managed)
7. Microsoft Foundry

Its status is stable on each of them. Whichever of the seven the co-founders pick, the Messages API is offered there for all models, so the hosting argument does not decide whether they can use it.